**I assumed a Claude Managed Agents agent gets either the built-in tools or my own tools, not both. Do I need two agents?**

One agent can have both. The `tools` array of `POST /v1/agents` (beta `managed-agents-2026-04-01`) accepts the built-in `agent_toolset_20260401` toolset alongside custom tools. Permissions go in different places: the toolset nests its policy under `default_config.permission_policy` and switches individual tools through `configs`, while a custom tool holds `permission_policy` on its own definition.

```json
"tools": [
  {
    "type": "agent_toolset_20260401",
    "default_config": { "permission_policy": { "type": "auto" } },
    "configs": [
      { "name": "web_fetch", "enabled": false },
      { "name": "web_search", "enabled": false }
    ]
  },
  {
    "type": "custom",
    "name": "run_linter",
    "description": "Run the project linter on a file",
    "input_schema": {
      "type": "object",
      "properties": { "file_path": { "type": "string" } },
      "required": ["file_path"]
    },
    "permission_policy": { "type": "auto" }
  }
]
```

Under `auto`, a call can pause for your approval.